Supplier information in the claude-for-manufacturing consolidated dataset has no anchor tab; supplier is a join key that lives on `purchase_orders`, where each PO line joins on part and supplier ID. Other plant records have tabs at their own grain. A stoppage is a row in `downtime_events` and a maintenance ticket is a row in `maintenance_work_orders`, both joined on asset. A measurement vs spec goes to `inspection_results`, joined on lot or production work order. `inventory` is per part per location, `plan` is per part per date, and `ncrs` is per NCR. With `production_output`, these eight tabs form the contract's "other inputs."